# Troubleshooting Theme examples: a missing, still or vanished scene

Theme examples is the plugin in Anthropic's `claude-plugins-official` repository that paints animated scenes behind the Claude Code desktop window. Each symptom below has a documented explanation.

**The reply says this window may not draw themes yet.** The plugin depends on a version of Claude Desktop that draws a mod's backdrop behind the chat. The note is added on applying or previewing a theme, or on typing `/fireworks`, when no window has said it draws one. Commands continue to answer, and a theme applied to the project has been saved regardless.

**A fresh session shows nothing.** In a new session, and after /clear, the theme stays absent until a message is sent. A reopened archived session also shows none at first.

**A remote session lacks the saved theme.** Sessions that run elsewhere, for example over SSH or in WSL, share no saved theme with the sessions on the local machine.

**The scene does not move.** When the system asks for reduced motion, each scene rests in a composed picture and the bursts of a fireworks show are deliberately hidden. The app also stops a scene's motion where it draws without GPU acceleration. Its own Motion setting may or may not stop the scene, depending on the app's version; the mod reads no setting of the app.

**The window is bare after a preview or fireworks show.** This happens when another backdrop mod is installed, and it lasts until that mod sets its backdrop again.

**Another plugin's theme disappeared.** A session holds one theme at a time. On newer versions of Claude Code, clearing a theme removes whichever one stands, even if a different plugin set it.